A reporter covering labor and technology wants to know why an organization of nannies, cleaners and caregivers picked one AI company over the others. For the National Domestic Workers Alliance (NDWA), which built its Ask Aya support tool on Claude, the answer came in two steps. Alistair Stephenson, NDWA's Chief Strategy and Impact Officer, said that Anthropic's public emphasis on safety was "our entryway into the conversation." That started the discussion, and from there the deciding factor was privacy. Anthropic's case study gives the reason: the domestic workforce includes vulnerable communities, so the security of user data was the first thing the team evaluated in choosing a model. The reporter can accurately describe safety as the opening and privacy as what settled the choice.